**Does the sampling caveat stop at the Opus line?**

*Q: I route traffic between Claude Haiku 4.5 and Claude Sonnet 4.6. I assumed the warning about sampling settings and the watermark was an Opus thing. Am I clear?*

No, both of your models are included. The advice to leave `temperature`, `top_p`, and `top_k` out of requests when you need Anthropic's text watermark (the mark carried by text from supported Claude models) applies to six models:

- Claude Opus 4.6
- Claude Sonnet 4.6
- Claude Opus 4.5
- Claude Sonnet 4.5
- Claude Haiku 4.5
- Claude Opus 3 (model access on request)

On any of these, setting one of the three sampling parameters to a non-default value means the output might not carry the watermark, so review both of your routes.